**"Agency" in Claude Academy's AI Fluency course: does that mean the AI acts with no setup from me?**

No, you set it up. The course "AI Fluency: Framework & Foundations" defines Agency as the way of engaging with AI in which you configure the AI to work independently on your behalf. The independence belongs to how the AI works once configured, and the work is done for you. Your part is the configuration, which means establishing the AI's knowledge and behavior patterns. Agency is one of three modes in the lesson "Why do we need AI Fluency?", together with Automation and Augmentation.